**Q: Our clinic runs on Clio. I take it the legal-clinic plugin's communications log picks up our call logs and emails from there on its own?**

No. The `/client-comms-log` skill in Anthropic's claude-for-legal repository does not log communications automatically from outside systems. Its documentation does mention Clio, but as a possibility: if a clinic uses a case management system such as Clio, an integration could pull call logs and emails automatically. The documentation then says, "That's a future add; not v1." In v1, entries come from the student, who writes a short account after each contact, and the skill formats that account and appends it to the case's log.